Rafael, an Owner on a consultancy's Team plan, shows his partners an estimate of what Claude Code is worth to the firm each year. One partner distrusts any number whose arithmetic she can't see and says the assumptions behind it probably don't match a twelve-person shop. Rafael starts rebuilding the calculation in a spreadsheet.

He can skip that work. On the Value tab of Claude Code analytics, which presents estimated productivity lift, cost per commit and estimated annual value, every formula is shown inline. The partner can read how each figure is derived right on the page. The inputs are editable too: Rafael clicks any input, changes it to match the firm's own assumptions, and the estimates recalculate. To get there, he opens Analytics > Claude Code at claude.ai/analytics/claude-code and selects "Value".